Pub-quiz questions can be about anything, so the maker of a trivia-writing agent cannot predict which sites it will need for fact checking. Maintaining a list of approved hosts turned into a weekly chore, and the agent kept hitting pages that were missing from it.

In Claude Managed Agents, outbound access is set in the `networking` block of the environment, the reusable template from which a session's container is created. The policy that fits open-ended research is `unrestricted`:

```json
{
  "networking": {
    "type": "unrestricted"
  }
}
```

This gives the container full egress, with one exception: a general safety blocklist still applies. The policy also places no limit on the `web_search` and `web_fetch` tools, whereas `limited` networking binds both tools to the environment's `allowed_hosts`. To shut out particular sites for a web tool, the developer can set `blocked_domains` on that tool's `configs` entry in the agent toolset.